**Q: Is Anthropic running anything for government teams that already have Claude through a cloud provider but haven't rolled it out to staff yet?**

Yes. Anthropic listed a webinar titled "Best Practices for Government: Expanding Claude Across Your Department", scheduled for January 20, 2027, from 3:00 to 4:00 PM GMT. Its audience is government departments in that position: they can access Claude through their cloud provider and now want to bring it to their teams. The listing frames the session around the question "Where do you start?" The featured speakers named were James Lowe and Aidan Patrick, both Members of Technical Staff at Anthropic, and Nini Mishra, who works in Public Sector Customer Success at Anthropic.